**Q: I'm new to the privacy-legal plugin. If a feature picks up a type of data our policy never mentions, or keeps data longer than we said, will the use-case triage treat that as a problem?**

Yes, both appear on the list of common conflicts that the use-case-triage skill in Anthropic's claude-for-legal repository tells Claude to catch. The first case is a policy that says "we collect X, Y, Z" while the activity collects W. The skill gives two ways out: update the privacy policy before launch, or stop collecting W. The second case is retention. When the privacy policy states retention limits and the proposed activity keeps data longer than those limits allow, the skill counts that as a conflict with the policy as well. Claude looks for both during the privacy policy conflict check, Step 4 of the triage.